A test harness that has Claude Fable 5.2 click through a web app in the developer's own browser, with calls routed via Amazon Bedrock, leans on a combination that Anthropic's docs do not list. Substituting Claude Mythos 5.2, or a desktop for the browser, changes nothing. The piece to avoid relying on for these two models on Bedrock is the set of SDK classes that connect browser use or computer use to your own browser or desktop.